A photo-archive company tags old image captions overnight with Claude and also answers live searches during the day. Someone proposes moving more work to batch processing, and the manager asks how much of the money already goes that way.

The Usage and Cost Analytics API answers this when `service_tier` is added to the grouping of the cost read:

```
GET /v1/organizations/analytics/cost
  ?group_by[]=model
  &group_by[]=cost_type
  &group_by[]=token_type
  &group_by[]=service_tier
  &starting_at=<UTC midnight>
  &ending_at=<UTC midnight>
```

The rows now separate spend by service tier, and summing `amount` (in cents) for the batch tier shows what already batches. The manager can weigh the proposal against that share. This read does not apply to a Claude Enterprise organization, which can't split its reports by service tier.